**An inner class that never gets filled with the response**

Placing a response class inside another Java class without the `static` keyword makes it a non-static inner class, and the Claude Java SDK then has no way to build an instance from Claude's structured outputs JSON. There are two fixes: move the class to the top level, or mark it `static`.

```java
static class BookList { public List<String> books; }
```

The limitation belongs to the library that the SDK uses to deserialize JSON responses, Jackson Databind, in the package `com.fasterxml.jackson.databind`.